Write tools in Claude's Microsoft 365 connector that are still blocked by default, and that an admin hasn't changed, will be turned on and set to Needs approval on or after December 9, 2026. These tools let Claude send, create, or update content, and the change concerns Team and Enterprise organizations that added the connector before November 9, 2026. To keep a tool off, the admin must set it to Blocked. Tools stay blocked if the whole connector is Blocked, and organizations that have enabled HIPAA aren't part of the change.